Every Friday, an IT administrator at an insurance firm messages the engineering managers to ask whether their developers are actually using the coding tool that came with their Claude Enterprise seats. She copies the replies into a spreadsheet, and half the rows stay empty.

Claude Enterprise gives admins this information directly. To view usage analytics for Claude Code, she navigates to Analytics > Claude Code. That view replaces her weekly round of messages with usage analytics for the organization.

Her monitoring doesn't have to stop at the developers' terminals. A Claude Enterprise admin can monitor usage across all surfaces, meaning both Claude.ai and Claude Code, so she can follow usage by claims staff who chat in Claude.ai as well as by the engineers who work in Claude Code.